**A marketplace refused for its name**

Claude Code can ignore a plugin marketplace purely because of what it is called, for instance when the name is a variant spelling of one reserved for official Anthropic marketplaces. Re-adding the catalog with an unchanged name meets the same refusal, so the step to take is removal, using the command printed after `Remove it:` if one is shown. The message gives no reason sentence in this case. It shows `(see the debug log)` after `is added but ignored`, and that log names the entry.